Fully retiring an API key that you gave Claude for a Claude Science plugin's site takes two actions. You revoke the key at the site itself, because it keeps working there even after Claude no longer holds it. You also delete the saved copy in Claude, which is done, like swapping in a new key, under **Settings > Capabilities > Credentials**.